**Incognito chats**

Incognito chats in Anthropic's consumer Claude products, such as the Free, Pro and Max plans, are not used to improve Claude. The exclusion holds even if the user has enabled Model Improvement in Privacy Settings, which is the option that allows Anthropic to use chats and coding sessions to improve Claude. Turning Model Improvement on therefore does not bring Incognito conversations into that use.